Tenants report leaks and broken heaters through a form, and a Python service asks Claude to sort the reports by urgency. The property manager wants the log to say whether a failed call was about budget, traffic, the network or something else.

The latest version of the Anthropic Python SDK separates these four kinds:

```python
client = anthropic.Anthropic()

try:
    client.messages.create(
        model="claude-opus-5-6",
        max_tokens=1024,
        messages=[{"role": "user", "content": "Rate urgency: heater is off"}],
    )
except anthropic.EnforcedSpendLimitReachedError as e:
    print("Spend cap:", e.api_message)
except anthropic.RateLimitError as e:
    print("Rate limited:", e.request_id)
except anthropic.APIConnectionError:
    print("No response")
except anthropic.APIStatusError as e:
    print(e.status_code, e.type)
```

The first branch matches a single error code, the monthly spend cap. The second matches a single HTTP status, any other 429. The third covers calls with no response, such as a network failure or a timeout, and the fourth takes all remaining error responses. An error reaches this code only after the SDK's own retries, if any, have failed.